A community college instructor wrote a Linux bot for her online seminars and expected its stop-video call to switch off a student's camera. She wants to know why that approach cannot work.

The Zoom plugin's video-sdk skill, in Anthropic's knowledge-work-plugins repository, states the rule for the Zoom Video SDK for Linux: feature helpers, the objects obtained from the `IZoomVideoSDK` singleton through getters such as `getVideoHelper`, control the local user's own streams and actions. They do not control other users' streams.

```cpp
IZoomVideoSDKVideoHelper* video = video_sdk_obj->getVideoHelper();
video->stopVideo();
```

This code stops the bot's own video. Other participants' media is received by subscribing instead: to a user's `GetVideoPipe()` for video, to a user's `GetSharePipe()` for screen share, and through the audio helper's `subscribe()` plus callbacks in `IZoomVideoSDKDelegate` for audio.